Sensor exports in an uncommon format keep crashing a beekeeping app. Its Model Context Protocol (MCP) server offers the exports as resources, and the step that prepares one for a message to Claude stops with `UnsupportedMCPValueError`. The developer's aim was only to get the export uploaded.

The error comes from `mcpResourceToContent()`, the Anthropic TypeScript SDK helper that makes message content from a resource. It throws when the Claude API doesn't support the value, and an unsupported MIME type is one such case. For uploads, the matching helper is `mcpResourceToFile()`, which accepts any MIME type. Pass its output as the `file` of `anthropic.files.upload()`:

```typescript
import { mcpResourceToFile } from "@anthropic-ai/sdk/helpers/beta/mcp";

const fileResource = await mcpClient.readResource({ uri: "file:///path/to/data.json" });
await anthropic.files.upload({ file: mcpResourceToFile(fileResource) });
```

Both helpers sit on the SDK's beta helper path, and `mcpClient` is a connected `Client` from `@modelcontextprotocol/sdk`.